After fixing edits that invalidate `thinking` blocks on a Claude API model such as Claude Fable 5.2, a team needs to know where the safeguards live and what is still pending. The pending item is one of these: approval of a measurement budget, an eval that must exist first, or the plain statement "no changes recommended", which counts as success. The locations of the production setting (`"error"` or `"drop_block"`), the CI replay and the alert are written just before it. These entries close a preserved-thinking migration report.